Ingrid, a finance analyst, is preparing a quarterly slide and worries that adding up daily totals of newly made Claude Design projects will count some twice. For creation counts in List User Activity (`GET /v1/organizations/analytics/users`), it will not. The endpoint is for Claude Enterprise organizations and needs an API key with the `read:analytics` scope.

Fields such as `design_metrics.distinct_projects_created_count` and `chat_cowork_unified_metrics.chat.distinct_artifacts_created_count` are exact in date-range mode, meaning a request with `starting_date` and `ending_date`. A creation belongs to exactly one day, so per-day counts never overlap, and their sum over the window is the exact number of distinct creations. This differs from fields like `design_metrics.distinct_projects_used_count`, which are approximate over a range, with typical error under 2%.